**Q: I set `sandbox.enabled` to `true` in Claude Code. So if the sandbox can't start, nothing runs, right?**

No, enabling the sandbox doesn't give you that. The sandbox isolates the Bash commands Claude runs from your filesystem and network, and a second key, `sandbox.failIfUnavailable`, decides what happens when it can't start. While that key is `false` or unset, which is the default, Claude Code can run commands unsandboxed.

Native Windows in strict sandbox mode behaves differently. Strict sandbox mode is the option that turns off retries of commands outside the sandbox. In that combination, Claude Code refuses PowerShell commands, other than some excluded ones.

To get an error at startup when the platform or dependency check fails, set `sandbox.failIfUnavailable` to `true`. An Anthropic-hosted environment can still start and run commands unsandboxed.